**Worked example: revising a sneaker ad prompt with the QuickDesign checklist**

Suppose a user working with Claude and the QuickDesign skill (from the anthropics/claude-plugins-community repository) has sent an avatar selfie and two photos of a sneaker, one from the side and one from the top. They want a user-generated-content (UGC) style image made with `nano-banana-2`. Claude's first draft attaches the avatar and the side photo, opens with "Compose a vertical 9:16 frame..." and describes the shoe as a "beige sneaker with suede toe and ripstop body". The skill's multi-reference guide ends with a checklist to run before generating, and it catches several problems here.

**Re-scanning the conversation.** The checklist begins by having Claude reread the user's messages to establish which references were really uploaded. Doing so turns up the top-view photo that the draft left out.

**Allocating references.** One image is allotted to subject identity, so the selfie is passed once. For a product or prop, the checklist calls for every angle the user supplied, typically 1 to 3, so both shoe photos go in. References are labelled in submission order: the avatar is `@Image1`, and the shoe views are `@Image2` and `@Image3`.

**Trimming the prose.** The color and materials of the shoe are already visible in the two product photos. Wording that repeats what a reference shows is cut, leaving the images to carry that information.

**Changing the verb.** The checklist asks for an edit-style prompt (`Edit @Image1: ...`) in place of a compose-style one (`Compose a frame...`). The skill's stated reason is that compose wording triggers regeneration, and the avatar's authenticity is lost.

The revised prompt opens with `Edit @Image1:` and asks for the held shoe to match `@Image2` and `@Image3` exactly.